"I only print the second call, since that's the one that matters," says the developer of a ski-resort trail-report writer. His test shows a single number, and he cannot tell what the first Claude API call did.

A cache probe, the scratch script that checks prompt caching by sending one representative request twice with identical bytes, prints four usage meters and prints them for both requests. Two are cache meters: `cache_creation_input_tokens` and `cache_read_input_tokens`. Two are regular meters: `input_tokens` and `output_tokens`. In Python, given the usage of each response as a dictionary:

```python
METERS = ("input_tokens", "cache_creation_input_tokens",
          "cache_read_input_tokens", "output_tokens")

for name, usage in (("first", first_usage), ("second", second_usage)):
    print(name, {m: usage[m] for m in METERS})
```

Eight values let him compare the two calls side by side. The probe exits non-zero if the second `cache_read_input_tokens` is zero. Running it spends real tokens and may execute the project's tools.